# Argument by argument: the Anthropic Terraform provider block on a cloud platform

Each entry covers one argument of the `provider "anthropic"` block and the platforms where it applies. The complete argument list is on the Terraform Registry at `registry.terraform.io/providers/anthropics/anthropic`.

**`platform`.** This argument points the provider at a cloud platform. It takes `"aws"` for Claude Platform on AWS, `"google_cloud"` for Claude Models on Google Cloud (Anthropic managed), or `"bedrock"` for Claude Managed Agents on Amazon Bedrock.

**`aws_region` and `aws_account_id`.** Both are mandatory with `"aws"` and with `"bedrock"`. The region rule differs between the two. With `"aws"`, give the AWS region of the workspace. With `"bedrock"`, give a region where Claude Managed Agents is available.

**`google_cloud_project`.** A `"google_cloud"` block must name its project here, for example `"my-project-id"`. Together with `platform` and `workspace_id`, it completes the three arguments that such a block requires.

**`workspace_id`.** Its meaning depends on the platform:

| `platform` | Required | What the value names |
|---|---|---|
| `"aws"` | Yes | A workspace, such as `wrkspc_01AbCdEf23GhIj` |
| `"google_cloud"` | Yes | A workspace, such as `wrkspc_01AbCdEf23GhIj` |
| `"bedrock"` | No | An Amazon Bedrock project: `default`, or an ID beginning `proj_` |

Leaving it out on Bedrock selects `default`. On Google Cloud, the workspace may be the Default Workspace, one you made in the Claude Console, or one that the `anthropic_workspace` resource created in a separate configuration.

**`organization_id`, `profile`, `api_key`, `auth_token`, `base_url`.** None of these five is available when `platform` is `"bedrock"`.

**`aws_profile`.** Despite the similar name, this is a different argument from `profile`. It names the AWS profile whose credentials the provider uses, and it is the way to choose a named set of credentials in a Bedrock block.